Zoom Whiteboard's Collaborator endpoints appear with `:admin` scopes only in the granular OAuth scopes reference of the Zoom plugin, held in Anthropic's knowledge-work-plugins repository. `whiteboard:write:collaborator:admin` is for sharing a whiteboard to new users or team chat channels, and `whiteboard:update:collaborator:admin` is for updating collaborators. `whiteboard:read:list_collaborators:admin` gets a whiteboard's collaborators, and `whiteboard:delete:collaborator:admin` removes a collaborator from it.